When a team splits up review of a legacy modernization's first outputs, three groups are involved. Engineers who know the system look at `topology.json` and `TOPOLOGY.html`. The engineering lead or sponsor reads `ASSESSMENT.md` and `REPORT.html`. The owner of the build checks `PREFLIGHT.md`, covering the five preflight answers, the scope boundary and the build checks. These pairings are suggestions made in the README of Anthropic's Code Modernization plugin for Claude Code, the plugin that writes those files.